**Q: I keep seeing "OBF" in the Zoom plugin's notes on Linux meeting bots. What is it, and how do I get one?**

An OBF token lets the bot join a meeting "on behalf of" a particular Zoom user. The Linux Meeting SDK bot guide in the partner-built Zoom plugin (`anthropics/knowledge-work-plugins`) obtains it with a POST request to that user's token endpoint, passing `type=obf` and `ttl=7200` and authorizing with a bearer access token:

```bash
curl -X POST "https://api.zoom.us/v2/users/{userId}/token?type=obf&ttl=7200" \
  -H "Authorization: Bearer YOUR_ACCESS_TOKEN"
```

The guide's sample response has two fields, `token` and `expire_in`:

```json
{
  "token": "eyJhbGc...",
  "expire_in": 7200
}
```

The guide warns that the bot cannot join until that user is present in the meeting.